Two people at a cybersecurity firm ask Claude for numbers from Common Room. One manages the East sales team and is curious about West. The other is a workspace admin who wants the whole company in one report.

According to the manager-report skill in the Common Room plugin (Anthropic's knowledge-work-plugins repository), managers can query only the teams they manage and their sub-teams, and anything else is denied. The East manager's request for West fails, and the skill has Claude say so plainly.

Admins and owners can query any team. For the whole workspace, Claude lists objectType `Persona`, the object that represents teams, with no filter and limit 1000. It then passes every id whose `parentId` is null. Ids passed as `filters.personaIds` include their sub-teams, so the admin's report covers the teams beneath them.